**Q: Does listing my classes and exam formats in the claude-for-legal law-student setup actually change anything later, or is it just stored?**

It changes what several other skills do. In Anthropic's law-student plugin, the answers from Part 1 of `/law-student:cold-start-interview` feed `/law-student:study-plan` and `/law-student:outline-builder`. Each class you list becomes a scheduled study block. The exam format you give for a class drives what `/law-student:exam-forecast` and `/law-student:irac-practice` prepare you for. For each class, Part 1 records the name, the exam format and where you are in the syllabus. If a class ends up with no exam format captured, the skill has Claude name that gap before writing your profile and offer to fill it in then.